Anyone with access to `data/` on a Docker Compose host, or to the install namespace's Secrets on Kubernetes, can read a certificate authority (CA) key that you deploy with a Claude Enterprise MCP tunnel. If that key belonged to the company CA, those readers would hold the company's CA key. For this reason, never deploy the company CA: the CA that you deploy is one created solely for that tunnel. The rule applies to the certificate option in which you create the CA and give it to the stack's setup component, named "Your own CA".